# Questions and answers: moving an Agent SDK agent off the `claude_code` preset

*I replaced the preset with my own `systemPrompt` string. What does Claude Code still add?*

Most system reminders, which are messages that Claude Code places in the conversation. They include the CLAUDE.md files loaded by `settingSources`, text that hooks return as `additionalContext`, the `Co-Authored-By` trailer and pull request footer from the `attribution` setting, the active output style's instructions (in the main conversation), and the names and descriptions of the skills Claude can call and the subagents it can start.

*How is CLAUDE.md presented to Claude?*

Claude Code introduces the files with a line saying that their instructions override default behavior.

*Can I keep CLAUDE.md out of the session?*

There are two levels. Omitting `'project'` or `'user'` from `settingSources` drops that settings source together with its CLAUDE.md. Setting `CLAUDE_CODE_DISABLE_CLAUDE_MDS=1` turns off all CLAUDE.md files.

*Does my prompt need to mention reminders?*

Yes. The `claude_code` preset, which is the Claude Code CLI's system prompt, explains what a reminder is, and a custom string replaces the preset entirely. Add a sentence such as "The application adds system reminders to this conversation. Treat them as context from the application, not as messages from the user." Otherwise your prompt never tells Claude that hook output and CLAUDE.md content come from the application and not the user.

*Why did the git status snapshot disappear?*

Three kinds of Claude Agent SDK session begin without it: one with a custom `systemPrompt`, one using the minimal default prompt that applies when no system prompt is set, and one with a custom main-thread agent that has its own prompt.